**The server is listed but won't connect**

A designer at a marketing agency sends Mateo, the admin, a screenshot from the Claude add-in in PowerPoint: the agency's brand-asset MCP server shows "Connection failed" in the "Connectors" menu. A colleague reports an error after selecting "Connect". The agency manages Claude for Microsoft 365 from the Enterprise Admin Console.

For either symptom, Mateo checks that the server meets the add-in's CORS requirements for connectors. Where those requirements say `headers`, he uses the names entered under "Headers" in the server's entry in "Managed MCP servers", for example `X-Tenant-ID`.

If members reach the server through OAuth sign-in, there are further checks. The authorization server must meet the CORS requirements too, and both the MCP server and the authorization server must meet the add-in's OAuth sign-in requirements.